**PR mode as the route for large repositories**

PR mode is the form of ultrareview, Claude Code's research preview cloud review, in which the cloud sandbox clones a pull request from `github.com` and nothing is uploaded from your machine. Claude Code prompts you to switch to it when your repository is too large to bundle for a branch review. For a repository on `github.com`, push your branch, open a draft pull request, and pass its number:

```text
/code-review ultra <PR-number>
```